**Q: Command and flags for the ip-legal setup interview?**

The cold-start-interview skill of the ip-legal plugin in Anthropic's anthropics/claude-for-legal repository is invoked as a slash command, with two optional flags:

```
/ip-legal:cold-start-interview
/ip-legal:cold-start-interview --redo
/ip-legal:cold-start-interview --check-integrations
```

The bare command runs the interview that learns a lawyer's IP practice and writes the practice profile. Adding `--redo` re-runs the interview on a plugin that is already configured. Adding `--check-integrations` re-probes the integrations only and does not repeat the interview questions.